Jonah built one-click setup so that customer administrators can link his survey product to their Claude organization, but the button they are supposed to click never appears in Claude.

His feature is express admin setup for Enterprise Managed Auth (Claude Team and Enterprise plans), which lets an administrator register a trusted issuer of identity assertions from Claude's auto-connect setup. It depends on the scope `ema_issuer:manage`, which allows turning on Enterprise Managed Auth and setting the trusted issuer for one workspace, meaning one customer tenant. Claude shows the **Connect** button when the scope is listed in `scopes_supported` in the authorization server metadata:

```json
{
  "scopes_supported": ["ema_issuer:manage"]
}
```

If Jonah prefers not to advertise the scope, he can email `mcp-review@anthropic.com` to have his directory listing marked instead.